Dmitri wrote the client application for an agent at a furniture retailer. He is planning which confirmation prompts his code must handle, and he wonders whether one will arrive when the service takes stock of the skills in the folder he supplied.

No such prompt arrives. In Claude Managed Agents on Amazon Bedrock, the service makes the list of sandbox skills, the skills in a folder given to the session's sandbox, by running a fixed command in the sandbox. It never asks the client to confirm that command.

Dmitri's client therefore needs no approval handling for this step, and the absence of a confirmation request is expected behavior. The condition he should check is a different one: the model gets the list of skills only if the session's agent has the `bash` tool enabled.